# Runbook: Cyber Verification Program on Google Cloud Agent Platform and Amazon Bedrock

This runbook is for organizations approved for Anthropic's Cyber Verification Program (CVP), which adjusts Claude's cyber safeguards for verified security work, and that reach Claude through a cloud provider.

## Plan the accounts

When more than one tier is approved (Defense Access, Red Team Access, or Specialized Access), handle each grant as privileged access. Every grant gets its own cloud account, workspace, or role.

## Google Cloud Agent Platform

Run all four steps for every project:

1. Link the project under Linked accounts in the Verification Portal.
2. Turn on the tier under **Programs**.
3. Open the Claude model in **Model Garden** and accept the Advanced AI Safety Addendum.
4. Use Google's `setPublisherModelConfig` API to set `dataSharingEnabledProvider` to `ANTHROPIC`. Data sharing is turned on separately for each model and each location in use.

## Amazon Bedrock

Confirm eligibility first. By default CVP requires human review of automated safety flags, and Bedrock does not support that review yet. For now, only organizations with a data retention exemption for Claude Fable or Claude Mythos models that covers CVP can use the program on Bedrock. The Anthropic account team can say whether a given exemption covers it.

## Claude Mythos timing

Expect Claude Mythos access on cloud partners to begin about five business days after CVP approval. An organization with a committed contract with Anthropic has two more tasks: complete the short form that the account team sends, then accept the private offer in the cloud marketplace. Anthropic provisions Mythos after both are finished.